A librarian cataloguing an online archive wants to know how many links a page contains, without counting by eye. Her technical volunteer drafts a snippet for the Claude Messages API browser toolset and begins it, out of habit, with `return`.

That word has to go. The `javascript_exec` action executes the JavaScript in its `text` field in the page context, with access to the DOM (the page's element tree), `window` and page variables. It returns the value of the last expression, so the code should be written as the expression to evaluate, and it must not use `return`.

The corrected input:

```json
{"text": "document.querySelectorAll('a').length"}
```

The value of that expression is what the action returns. The `tool_use` block has `name: "javascript_exec"` and `toolset_name: "browser"`, and its input type is `BrowserJavaScriptExecInput`.